Sessions in Claude Desktop on third-party (3P), the deployment mode that routes inference through an organization's configured provider, are local. Code sessions over SSH are the one exception. The device must be awake to run long processes and scheduled tasks. When a scheduled task is missed because the device is asleep, it runs once the device wakes up.